**Adding a new RBAC group or seeing the existing ones**

One path, /v1/organizations/rbac_groups, serves both adding a role-based access control (RBAC) group to an organization and listing the groups it has. A POST makes a new group and yields one `BetaRBACGroup`, and a GET yields a `SyncPageCursor[BetaRBACGroup]`. In the Anthropic Python SDK, where these calls are in beta, the POST is `client.beta.organization.rbac_groups.create(**params)` and the GET is `client.beta.organization.rbac_groups.list(**params)`.

```python
# client: an SDK client; each dict: request parameters
existing = client.beta.organization.rbac_groups.list(**list_params)       # GET
new_group = client.beta.organization.rbac_groups.create(**create_params)  # POST
```